**To drop repeats, I plan to skip any Claude Managed Agents webhook whose `data.id` I've already seen. Sound right?**

That would discard real events. `data.id` identifies the resource, and one session can produce many events, such as `session.status_run_started` at every transition to `running`.

Deduplicate on the top-level `event.id`. It is unique per event, not per delivery, and every attempt for an event carries the same value, which also appears in the `webhook-id` header. Endpoints in the Managed Agents beta can receive an event more than once, so record each `event.id` you process. When one shows up again, it is a retry and you can safely discard it.